**Deactivate** in the Claude government organization admin portal is off for two kinds of user. For a Primary Owner, the role that can do everything an Owner can and can also grant or remove the Primary Owner role, it stays off until their role is changed. For a tenant administrator, whose access is a separate tenant-level membership managed on the **Admins** page, it stays off until their admin access is removed. The organization's only active Primary Owner cannot be demoted, so a second person must be promoted to Primary Owner first.